Autocomplete offers nothing when a Java developer at a hotel chain types `mcp_server_name`, a field she saw in a Python example for the housekeeping agent. Her colleagues on PHP, C# and Go hit the same wall.

The fields of the beta MCP (Model Context Protocol) connector in Claude Managed Agents are spelled per SDK:

| Python/JSON | Java, PHP | C# | Go |
| --- | --- | --- | --- |
| `mcp_servers` | `mcpServers` | `McpServers` | `MCPServers` |
| `mcp_server_name` | `mcpServerName` | `McpServerName` | `MCPServerName` |
| `url` | `url` | `Url` | `URL` |
| `default_config` | `defaultConfig` | `DefaultConfig` | `DefaultConfig` |
| `permission_policy` | `permissionPolicy` | `PermissionPolicy` | `PermissionPolicy` |

She needs `mcpServerName`, and `defaultConfig.enabled` to turn a server's tools off by default. C# and Go also capitalize `Tools`, `Type`, `Name`, `Configs` and `Enabled`; the two languages part ways on the acronyms, `Mcp` and `Url` in C# against `MCP` and `URL` in Go.